**Q: Nobody is around to click "approve" when Claude Code runs in my script. How do I handle permission prompts?**

Combine two flags. `--allowedTools` pre-approves the tools the run needs, and `--permission-mode dontAsk` refuses most other calls that would have prompted for permission. For a `claude -p` run that reads files, edits them, and commits, that looks like this:

```bash
claude -p "prompt" \
  --allowedTools "Read,Edit,Bash(git add *),Bash(git commit *)" \
  --permission-mode dontAsk
```

Here `Read`, `Edit`, and the two git commands are approved in advance. The `dontAsk` mode refuses most of the remaining calls that would have prompted, not all of them.